Claude Duet can be allowed to access a project from Claude Code Projects, the public beta feature where Claude runs related tasks as parallel threads. Allowing a project in Claude Duet has a side effect: Claude in your other projects gains access to that project too. The exception is a project whose **Let Claude access this project from elsewhere** setting you turned off. Access between projects is available on Pro, Max, and Ultra plans.